An organization that wants to decide centrally whether Claude may retrieve webpages, or from which domains, can do so through an admin setting. An admin can disable the web fetch tool for the organization, after which Messages API requests listing it are refused with a 400 `invalid_request_error` whose message says web fetch is not enabled. Alternatively, the admin can leave the tool on and define allowed or blocked domains for it. Both settings are found on the Capabilities page of the Claude Console.